**The resume command that Claude Code prints when I exit used to show my session's name. Now it shows an ID. Why?**

Claude Code 2.1.299 (October 14, 2026) changed that line to name the session by its ID and no longer by its name. The reason is that nothing in a session name can then run when you paste the line.

Worktree sessions got a second change in the same release. If the long flags do not fit the terminal, the printed command uses `-w` and `-r`. If neither form fits for a kept worktree, rows above the command say where to run it.